`betas` is an optional list-of-strings argument on the `anthropic_beta_claude_tag_slack_workspace` data source of the Anthropic Terraform provider. It supplies extra values for the `anthropic-beta` header. Those values are sent in addition to `experimental-claude-tag-2026-10-21`, which this data source always sends, and in addition to the `betas` set on the provider itself.

```hcl
data "anthropic_beta_claude_tag_slack_workspace" "main" {
  id    = var.workspace_id
  betas = var.extra_betas # list of strings
}
```